To measure how much context remains in play once a Claude conversation has been automatically summarized, look at the last sampling step that the Messages API response reports. Under the threshold compaction beta (`compact-2026-01-12`), the step that writes the summary, typed `compaction`, precedes the step that writes the reply, typed `message`. The effective post-compaction context size is therefore given by the token counts in the last element of `usage.iterations`.